**Deadline for the end-customer ZDR eligibility steps**

The end-customer eligibility steps on Claude Platform determine which of your customers can get zero data retention (ZDR), and they are due before you offer an end customer ZDR on a model that the check covers. One exception exists: if Anthropic gave you a later date for a specific model, the steps for that model are due by that date. Even then, you might need to accept the Platform Zero Data Retention terms before the later date arrives.